Suppose an Ultra subscriber belongs to two Claude Console organizations and would like $100 of credit placed in each. That split isn't possible. The whole $200 is deposited in whichever single organization is linked to the plan. The same single-destination rule holds for the monthly API credits on all eligible plans, namely Max, Ultra, and Team.